**Q: Why is the same model listed two times in my Claude Desktop picker? We're on Claude for Government. I figured it's a duplicate and either one is fine.**

Don't treat them as interchangeable if you want the bigger context window, which is how much of a conversation Claude can keep in view at once. In Claude Desktop versions earlier than 2.31226.0, a model that offers the window of about one million tokens shows up twice in the model picker.

One of the two entries is marked **1M context window**, and in Code the mark is just **1M**. To be certain you are getting the larger window, check that the marked entry is selected at the moment you start a new conversation or task.